`--disable-slash-commands` is a CLI flag that Claude Code 2.0.60 added on December 6, 2025; it disabled all slash commands. The same version enabled two forms of the `/mcp` command for quickly toggling MCP servers on and off:

```
/mcp enable [server-name]
/mcp disable [server-name]
```

The first form turned servers on and the second turned them off.